**Q: On Ubuntu, m5-onboard sees my Cardputer-Adv, then flashing dies with `Permission denied`. I'm assuming the board is faulty and I should swap it?**

Probably not. The m5-onboard skill (from the cwc-makers plugin) describes exactly this pattern as a Linux permissions problem and says to check it before blaming hardware. Its `detect.py` script finds the port, but the flash step fails with `Permission denied` or `Could not open port`.

On most Linux distros, opening `/dev/ttyUSB*` or `/dev/ttyACM*` without sudo requires your user to belong to a particular group. The skill gives that group as `dialout` on Debian, Ubuntu and Arch, and `uucp` on Fedora. On Ubuntu, then, check whether your account is a member of `dialout`.